Before recommending a looping add-on to his game studio's programmers, a technical lead wants to read which tools its start command declares. For the `/ralph-loop` command of the Ralph Loop plugin for Claude Code, the answer is in the frontmatter, the block of settings at the top of `plugins/ralph-loop/commands/ralph-loop.md`. Two lines are relevant:

```
allowed-tools: ["Bash(${CLAUDE_PLUGIN_ROOT}/scripts/setup-ralph-loop.sh:*)"]
hide-from-slash-command-tool: "true"
```

The `allowed-tools` list has a single entry, a Bash pattern for the plugin's setup script, `setup-ralph-loop.sh`. That matches what the command executes: it runs this script to initialize the Ralph loop, in which the same prompt is fed back to Claude each time it tries to exit. The second line sets `hide-from-slash-command-tool` to the quoted string `"true"`. The lead can check both settings in Anthropic's anthropics/claude-plugins-official repository on GitHub.